**Up to eight searches behind one tool call**

Eight is the largest number of backend searches that one web search call in Claude Code may trigger. A call that Claude makes once can thus stand for several queries against Anthropic's web search backend. The built-in tool with this behavior is WebSearch, which returns titles and URLs of results without fetching the pages they point to.